The head of a mobile team wants her iOS developers to test builds by hand in the simulator shown inside the Claude Code desktop app, without Claude operating it. So far she has asked each person to switch off a toggle in the app, and some of them switch it back on.

An organization-level key replaces that honor system. `disableMobileSimulatorTools` blocks Claude's tools for the desktop app's iOS Simulator pane. The pane remains available for manual use, so testing by hand is unaffected, and nobody can re-enable Claude's tools from inside the app.

It works only in managed settings, the configuration her organization deploys, so she asks the administrator to add it to `managed-settings.json`:

```json
{
  "disableMobileSimulatorTools": true
}
```

The desktop app is what reads this key. Sessions in the terminal CLI ignore it.